An Admin API key, the kind of key that manages and reports on a Claude organization, is not the credential to use on two cloud platforms. On Claude Models on Google Cloud (Anthropic managed) and on Claude Platform on AWS, a program authenticates with that platform's own credentials in place of an Admin API key.